When a client pulls a campaign, an ad agency's tool stops the bulk headline job and deletes its record, on the theory that a stopped job produces nothing. A week later the client returns, and the agency regenerates everything.

Some of that work may have been available. A canceled batch in the Message Batches API ends up with `processing_status` set to `ended`, and it might contain partial results for requests processed before cancellation. The polling loop used for normal completion also shows when cancellation is finalized. In the Python SDK:

```python
import time
import anthropic

client = anthropic.Anthropic()
MESSAGE_BATCH_ID = "msgbatch_01HkcTjaV5uDC8jWR4ZsDV8d"

while client.messages.batches.retrieve(MESSAGE_BATCH_ID).processing_status != "ended":
    time.sleep(60)

for result in client.messages.batches.results(MESSAGE_BATCH_ID):
    if result.result.type == "succeeded":
        print(f"Keep {result.custom_id}")
```

Requests that never reached the model have the result type `canceled` and are not billed.